**Modified `thinking` blocks return a 400**

A `thinking` block whose text has been modified is its own 400 error in the Claude API. Storing the text truncated or re-wrapped and then replaying the block fails the request. When auditing a harness for preserved thinking, the feature of models such as Claude Fable 5.1 and Claude Haiku 5.5 that validates earlier reasoning on replay, look at how thinking text is saved and reloaded. Blocks go back in the conversation history verbatim.